**When Cmd+Esc goes to Game Overlay**

Recent macOS versions claim the Cmd+Esc key combination for Game Overlay. Mac users of Claude Code in VS Code therefore needed another way to move focus to Claude from the keyboard. The release of January 5, 2027, version 2.1.359, supplied one: pressing Ctrl+Esc puts the focus on Claude in VS Code.